# Case study: describing arguments in a Claude Code skill's name

A developer wanted a Claude Code skill that fixes an issue on a given branch, and tried to show the expected input in the frontmatter `name` of `.claude/skills/fix-issue/SKILL.md`:

```yaml
---
name: fix-<issue>
description: Fix an issue on a branch
---
```

**What went wrong.** The `/` menu never showed `fix-<issue>`, and typing it didn't invoke the skill. Claude Code refuses names containing `<` or `>`. Because those characters were only in the frontmatter `name` and not in the directory name, the skill itself still loaded.

**How it was found.** A startup notice in the interactive session said that names had been refused. To learn which one, the developer started Claude Code from the shell with `claude --debug` and searched the debug log for `[names]`.

**The repair.** The fix for a refused frontmatter `name` is to edit the `name:` line and remove the characters. The inputs went into the `arguments` list, which declares named arguments:

```yaml
---
name: fix-issue
description: Fix an issue on a branch
arguments: [issue, branch]
---

Fix issue $issue on branch $branch.
```

Names in `arguments` map to positions in order. Running `/fix-issue 42 main` expands `$issue` to `42`, the first argument, and `$branch` to `main`, the second.

**Picking up the edit.** After a `name:` edit or a rename, Claude Code needs a session restart unless the file is in a directory that it watches for changes.